An MCP (Model Context Protocol) server exposes three core primitives: tools, resources and prompts. What separates them is who holds control. The model controls tools, meaning Claude chooses when they are called. The application code controls resources and decides when to fetch them. The user controls prompts and decides when they run. Each primitive therefore answers to a different part of the application stack.